# Worked example: an agent that fails only under a service manager

A developer writes an agent with the Python Claude Agent SDK and tests it from a terminal, where it runs correctly. The same script, started by a service manager, fails on connect with `CLINotFoundError`.

**Step 1: place the error.** `CLINotFoundError` is one of a family of SDK symptoms that also includes `CLIConnectionError`, `ProcessError`, `CLIJSONDecodeError`, `Claude Code process exited with code N`, `Claude Code returned an error result` and a `structured_output` of `None`. The family covers CLI startup, CLI process exit, large tool calls and results, and structured outputs. This case is a startup failure, because no `claude` executable was found.

**Step 2: read the message.** It contains platform install instructions and no configured path. That is the form the error takes when `cli_path` is unset and the SDK has searched `PATH` and common install locations without success. Installing Claude Code would be the fix if it were missing, but the terminal run shows that it is present.

**Step 3: test in the right environment.** The developer runs this command in the service's environment:

```
claude --version
```

It fails there. Processes started outside the shell, whether by a service manager or an IDE, often receive a different `PATH`.

**Step 4: set an explicit path.** The developer adds `ClaudeAgentOptions(cli_path="/opt/tools/claud")`, with a typo, and gets a new message:

```
Claude Code not found at: /opt/tools/claud
```

A message that echoes a path means `cli_path` points at a missing file. The developer corrects the value to `/opt/tools/claude` and confirms that the file exists and is the `claude` executable.